**The agent went quiet, but the job did not**

A genealogy app asks its agent to index hundreds of parish registers. The agent replies that indexing has begun and ends its turn, so the app's code marks the task finished. Users then open an empty index.

The mistake is treating the end of a turn as the end of the work. With dynamic workflows in Claude Managed Agents (beta), the agent writes a program that runs many agents, and the server executes it in the background as a workflow run. During the run, the agent on the session's primary thread can keep working, check on the run, or end its turn.

The app should follow runs on the session's event stream, where phase events show progress through the run's named stages. It should also expect overlap, because a session can have several runs open at the same time, such as baptisms and marriages indexed together.